`egress.mode` in self-hosted Claude Managed Agents on Kubernetes limits only the sandbox's own traffic. It does not govern model calls or connections to MCP servers, because your server makes those. Both therefore work in every mode: `closed`, `gateway`, and `publicInternet`. An agent can still send data through them, whichever value `cma-values.yaml` sets.